Client-side tool search in the Claude API means replacing the built-in regex and BM25 variants with search logic of your own, such as embeddings or semantic search. You define a custom search tool, and when Claude calls it, you reply with a standard `tool_result` listing the tools found:

```json
{
  "type": "tool_result",
  "tool_use_id": "toolu_your_tool_id",
  "content": [{ "type": "tool_reference", "tool_name": "discovered_tool_name" }]
}
```

The API expands each `tool_reference` block into a full tool definition, the same way it does for built-in search.